An agent, in an app built with the Claude API, gives Claude a goal and a set of tools and expects Claude to figure out how to complete the goal through those tools. The developer provides the objective and the tools rather than a predetermined series of steps. Anyone who has given Claude tools and let it work out how to complete a task has already built an agent.